**Q: Was there a redesign of the admin menu in Claude recently? Which plans get it?**

Anthropic posted a Claude changelog entry on Dec 10, 2026, titled "Organization settings has a new menu." The change concerns the Organization settings menu in Claude, and at the time of the announcement it was rolling out on Team and Enterprise plans. Those are the two account types listed for the update. The redesign groups the menu's pages into collapsible sections and puts search and a notifications bell at the top of the page. Anthropic said in the same entry that settings, permissions, and links stay the same under the new menu.